A repository that keeps a Claude Approvals policy file in a subdirectory has a restriction on some of its custom classifiers: `advisory` is the only place where they belong. Moving such a classifier under `advisory` is the remedy when it was placed elsewhere. Claude Approvals, the GitHub check that shows whose approval a pull request still needs, asks for that move through the check title **Cannot evaluate: classifier outside advisory**.